`EnvironmentWorker` keeps one name across the Managed Agents (beta) SDKs, but each language imports this self-hosted worker class from its own path.

| SDK | Import path |
| --- | --- |
| Go | `anthropic-sdk-go/v2/lib/environments` |
| TypeScript | `@anthropic-ai/sdk/helpers/beta/environments` |
| Python | `anthropic.lib.environments` |

Go and Python both place the class under `lib` and `environments`, while TypeScript places it under `helpers/beta/environments`.